Four identifier-like values arrive on each Anthropic record at a translation agency, and a new developer has to decide where each one lives in the common event format. The records are Security posture activities from the Compliance API, and the format is the Open Cybersecurity Schema Framework (OCSF) 1.6.0.

Three values go into `metadata`, copied unchanged: `id` becomes `metadata.uid`, `type` becomes `metadata.event_code`, and `organization_uuid` becomes `metadata.tenant_uid`. The fourth, the `org_`-prefixed `organization_id`, goes to `unmapped.organization_id`.

```json
{
  "metadata": {
    "uid": "activity_01Kp5RvNd8Wc3TgMy6BxQf4Z",
    "event_code": "org_security_control_attestation_updated",
    "tenant_uid": "91012d09-e48b-438e-a489-1bebfd8fa6f9"
  },
  "unmapped": { "organization_id": "org_01JuY4bkwkH1x4PodBJaWmh2" }
}
```

This placement is for 1.6.0. In OCSF 1.7.0, `metadata.uid` identifies the OCSF event itself and `metadata.original_event_uid` holds the source's identifier.